Dates, video links and names are scattered through the long, chatty emails that Oleg's event-planning team receives. He is adapting a mail script to pull those details out and has to decide which Claude model it should ask. In the Claude Agent SDK email agent demo, a TypeScript listener (a script triggered by an email event) chooses through the optional `model` option of `context.callAgent`, which accepts `"opus"`, `"sonnet"` or `"haiku"` and defaults to haiku for speed.

The demo's Meeting Request Extractor overrides the default, and a comment gives the reason:

```typescript
model: "sonnet" // Better understanding for extraction
```

The line goes in the same options object as `prompt` and `schema`. The demo's email classifier example uses `model: "haiku"` for fast classification instead. Oleg's task is extraction of several details, which matches the meeting example, so he passes `"sonnet"`.